**I just inherited an Electron app built on the Zoom Meeting SDK and I'm trying to get a mental map of it. What are the main pieces of the wrapper I should expect to see?**

The Zoom plugin's Meeting SDK Electron architecture guide, part of the partner-built Zoom plugin in Anthropic's knowledge-work-plugins repository, names five core layers. First come the `zoom_sdk` bootstrap/auth wrappers. Next is a meeting service facade. Third are the feature controllers, which cover areas like audio, video and participants. Fourth are the settings service and its controllers. The last layer is a set of optional modules, including raw data, webinar and whiteboard. The guide describes the wrapper as a whole as a service + controller + event callback model.